**When a Claude Code skill setting silently does nothing**

A line in a skill's YAML frontmatter can have no effect while Claude Code shows no error message. One cause is spelling: unrecognized fields in `SKILL.md` are skipped without any report, so a typo or a dropped hyphen goes unnoticed. Compare each key character by character with its official form, such as `allowed-tools` or `disable-model-invocation`. The rule behind this is that a frontmatter field name has to be an exact match.